**Handling `agent.custom_tool_use` with async tools**

`agent.custom_tool_use` is the stream event for a call to a custom tool in Claude Managed Agents (beta). In a session with async tools, which let the agent keep working while calls run, the client acts on this event directly. If the call is allowed, the client does three things:

1. Starts the tool.
2. Keeps reading the event stream while the tool works.
3. Sends a `user.custom_tool_result` event when the tool completes.